**Comparing old and new models at the same effort**

A side-by-side evaluation that changes nothing but the model ID may not compare like with like. With no effort level in the request, Claude Sonnet 5.5, Sonnet 5 and Sonnet 4.6 run at `high`, while Claude Sonnet 5.6 runs at `medium`, and no error points out the gap. To match the previous default, name `high` as the effort level for Claude Sonnet 5.6. Trying several levels is the other way to settle the setting.